**Q: Strange one. My mid-conversation effort change worked in a test script, but the production client gets a 400 with `messages.6.output_config: Extra inputs are not permitted`. What does the 6 mean, and what's wrong?**

On the Claude API, that error means the request lacks the beta header. Per-message effort is a beta feature, and a request with `output_config` on a `system` message needs `mid-conversation-output-config-2026-07-01`. The error has the form `messages.N.output_config: Extra inputs are not permitted`, where `N` is the index of the `system` message in `messages`, so yours is at index 6.

In the Python SDK, call `client.beta.messages.create` and pass:

```python
betas=["mid-conversation-output-config-2026-07-01"]
```

On Amazon Bedrock, `Extra inputs are not permitted` can also mean that the model doesn't support the feature.